# How to Obtain Zoom Cobrowse SDK Credentials

These steps follow the cobrowse get-started guide in the Zoom plugin for Claude, published in Anthropic's knowledge-work-plugins repository.

**1. Confirm the prerequisites.** You need a Zoom Workplace account that has SDK Universal Credit, and a Video SDK app in Zoom Marketplace. The Cobrowse SDK is a feature of the Video SDK, not a separate product.

**2. Open the SDK account web portal.** In the Zoom Workplace account, go to **Advanced** > **Zoom CPaaS** > **Manage**.

**3. Click Build App.**

**4. Find the SDK credentials.** They appear in the Cobrowse tab.

**5. Save all four credentials securely.** One is public and three are private:

- The SDK Key is public. It appears in the CDN URL that loads the SDK and in the `app_key` claim of each JSON Web Token (JWT).
- The SDK Secret is private. It signs JWTs and is used server-side only.
- The API Key is private and serves REST API authentication, which is optional.
- The API Secret is private and has the same optional REST API purpose.

**6. Sign tokens with the right secret.** Cobrowse JWTs are signed with the SDK Secret, not the API Secret. The signature is computed over the encoded header and payload joined by a dot:

```javascript
HMACSHA256(
  base64UrlEncode(header) + '.' + base64UrlEncode(payload),
  ZOOM_SDK_SECRET
);
```

The guide marks one requirement here as critical: this signing must happen server-side so that the SDK Secret stays protected.